**Getting `storage_bucket_required` from Claude on Google Cloud. Cause?**

For a platform using Enterprise Frontier Safeguards (EFS, beta) on Claude Models on Google Cloud (Google managed), this error calls for two checks.

First, confirm that the bucket for the request's region is active. EFS stores retained prompts and responses in Cloud Storage buckets that you save per region, and Anthropic checks each one, usually in about half an hour. Retrieve the project's settings from the data controls API to see whether the bucket has the status `active`.

Second, confirm that you turned on EFS for the project. That means turning the project on in Anthropic's Verification Portal and having your Anthropic account team get Google to enroll it.